Fable, Mythos, and Haiku models are among those supported for skills, the file-based expertise resources of Claude Managed Agents (beta). The Fable models are `claude-fable-5-2`, `claude-fable-5-1`, and `claude-fable-5`. The Mythos models are `claude-mythos-5-2`, `claude-mythos-5-1`, `claude-mythos-5`, and `claude-mythos-preview`. The Haiku models are `claude-haiku-5-5` and `claude-haiku-4-5-20251001`.